A developer of an internal recruiting assistant got her Amazon S3 bucket activated, but linking it to a Claude workspace fails with the `already_registered` check. She thought that check applied only at activation.

The Admin API attach request for External Storage, used for customer-owned storage with Enterprise Frontier Safeguards (beta), can fail on it too. The remedy depends on which part of the request failed.

For `safeguards_storage`, the activation fix applies. If another Anthropic organization has used the AWS account, she verifies that she deployed this bucket's setup file and activates again. If that fails, or no other organization used the account, she registers a new bucket name with its own key and roles. For `transcripts_storage`, she contacts her Anthropic account team.

Where IAM roles have fixed names, such as `anthropic-efs-ingest`, this failure at attach can also mean another organization has used the AWS account.